A game studio keeps its design documents in Markdown, with each topic under a line that starts with `## `. A programmer has been copying topics into separate files by hand so that the studio's Claude API tool can pull one topic into a prompt.

A few lines of Python replace the copying. Structure-based chunking, a way to prepare documents for a RAG (Retrieval Augmented Generation) pipeline, splits a Markdown document on its header markers:

```python
import re

def chunk_by_section(document_text):
    pattern = r"\n## "
    return re.split(pattern, document_text)
```

The pattern `r"\n## "` matches a newline followed by two hash marks and a space, and `re.split` returns the text between those markers as a list of chunks. Each chunk represents a complete section. The function depends on guaranteed structure, so it suits these Markdown files but not plain text or PDFs that lack clear structural markers.